Model switching under preserved thinking, the Claude API feature that decides which earlier thinking blocks a supported model can use, follows a short procedure. Put the new model ID in the request and send the entire conversation as before. Two things should be avoided: stripping thinking blocks out of the history, and maintaining one history per model. A move from `claude-sonnet-5-5` to `claude-opus-5-6` therefore uses the same single history.